**Tool result events in Claude Code telemetry**

Tool result events, which Claude Code exports through OpenTelemetry, are the basis for studying tool usage patterns. Analyzing them reveals which tools are used most often, how frequently each tool succeeds, the average time tools take to execute, and how errors vary by tool type. For performance monitoring, track API request durations together with tool execution times to locate bottlenecks.